Moving Claude Tag management from API scripts to Terraform changes what silence means. A script that sends only `model` leaves a channel's `instructions` intact, because a direct Claude Tag API request changes nothing that it omits. A Terraform configuration that declares only `model` wipes `instructions`, along with `enabled`, `environment_id`, and `guest_policy`, and none of those stored values can be retrieved. One channel setting, the reply mode, survives omission in Terraform, and its name is `reply_mode`. The API is a beta for Claude Enterprise organizations only.